An epidemiologist planning a study needs two things early on. She has to find the standard terms for a disease, a medication and a laboratory test, and she wants to know how many patients in a research dataset match each one.

With the Helix GenoSphere plugin for Claude she can do both. The plugin lets users search standardized medical vocabularies covering conditions, drugs and labs, and it lets them obtain privacy-protected patient counts for any concept, such as a given condition or drug. Its tool list includes `search_concepts` and `get_patient_count`.

The patients being counted belong to Helix GenoSphere™, which the plugin's Claude marketplace listing describes as a research dataset of exome-sequenced participants with linked longitudinal electronic health record data. The counts are called privacy-protected, and the listing states that all responses are aggregated and statistically de-identified, with small groups suppressed.